A QA engineer at a newsroom, Felix, is testing a lead agent that hands work to helpers, and he wants to know which helpers it may start and at which versions. He reads it with the `anthropic_beta_agent` data source of the Anthropic Terraform provider (public beta), which retrieves a Claude Managed Agents agent. The list `multiagent.coordinator.agents` names the agents that the coordinator may spawn as session threads, each resolved to a specific version.

```hcl
data "anthropic_beta_agent" "lead" {
  agent_id = var.agent_id
}

output "helpers" {
  value = data.anthropic_beta_agent.lead.multiagent.coordinator.agents
}
```

Each entry has two nested attributes: `agent`, with an `id` String and a `version` Number, and `advisor`, whose `model` String is the advisor model id.